Which database MCP (Model Context Protocol) server fits depends on what the project runs, in the view of the Claude Code Setup plugin's claude-automation-recommender skill. Users of Neon serverless Postgres are matched with Neon MCP, and users of the Turso/libSQL edge database with Turso MCP. A project that talks to PostgreSQL with no ORM layer, manages schema through migrations, runs complex analytical queries, or needs actual data inspected to debug a problem calls for direct access, and the skill's recommendation there is PostgreSQL MCP.